**MCP server + Rust + Claude API. What's the helper module called?**

There isn't one: the Anthropic Rust SDK (the `anthropic` crate, in beta) includes no helpers for MCP, the Model Context Protocol. That leaves two ways to let Claude use a server's tools.

The first is the MCP connector, which is the substitute for the missing helpers. The second is to take the tools that the MCP server exposes and declare them as your own tools in the request. If you choose the second, remember that the Rust SDK has no tool runner either, so you will handle the tool calls in a loop that you write by hand.